**Postmortem: three changes that never reached the reviewer agent**

*Background.* A lead agent in Claude Managed Agents (beta, header `managed-agents-2026-04-01`) used the `multiagent_20261001` type, which Amazon Bedrock does not offer. It listed one subagent, an agent it can delegate to:

```json
"subagents": {
  "type": "enabled",
  "predefined_agents": ["agent_01J8XkN5uT3vHpLqRfWdY2"]
}
```

*Symptom 1: an edited reviewer prompt had no effect.* A bare ID string means the same as `{"type": "agent", "id": "agent_01J8XkN5uT3vHpLqRfWdY2"}`. With no `version`, the reference was resolved to the reviewer's latest version when the lead was created, and it stayed there. It is resolved again only when an update to the lead sends the list.

*Symptom 2: overrides set at session creation skipped the reviewer.* Agent configuration overrides apply to the agent that the session runs and to copies listed as `{"type": "self"}`. An entry referenced by ID is left untouched.

*Symptom 3: the reviewer was not among the agents listed for workflows.* A dynamic workflow is a program that runs many agents in the background, and it draws listed agents from `workflows.predefined_agents`. That list is independent of `subagents.predefined_agents` and, like it, is empty by default. The team had filled only the subagent list.

*Fix.* The team updated the lead and named version 2 of the reviewer in both lists. Both accept the same four entry forms (ID object, ID object with version, ID string, `self`) and follow the same rules:

```json
"subagents": {
  "type": "enabled",
  "predefined_agents": [
    { "type": "agent", "id": "agent_01J8XkN5uT3vHpLqRfWdY2", "version": 2 }
  ]
},
"workflows": {
  "type": "enabled",
  "predefined_agents": [
    { "type": "agent", "id": "agent_01J8XkN5uT3vHpLqRfWdY2", "version": 2 }
  ]
}
```